Reviewing a teammate's pull request for a board-game publisher's errata bot, a developer notices that the GitHub connection has no per-tool settings and asks what the bot will be allowed to do.

The bot runs on Claude Managed Agents, whose beta MCP connector links agents to Model Context Protocol (MCP) servers. The entry under review is the bare form:

```json
{"type": "mcp_toolset", "mcp_server_name": "github"}
```

With neither `default_config` nor `configs`, every tool that the server exposes is enabled. Enabled does not mean unattended, though. The toolset's permission policy defaults to `always_ask`, so each tool call waits until a user approves it. The reviewer can narrow the list of tools with `default_config` and `configs`, and can change the approval behavior with `permission_policy`. On Amazon Bedrock the default permission policy differs, so this reading would not carry over to a deployment there.